Last month Mei, an office administrator at an architecture studio, linked Gmail, Slack, Google Drive and Google Calendar to her Claude.ai account. Today she wants a status report on an office move and wonders whether anything else needs checking before she asks.

One more step remains. Building a project status report from these four tools takes two things: connecting Google Drive, Gmail, Google Calendar and Slack to Claude, and making sure they are toggled on in the chat bar settings. Mei has done the first, so she opens the chat bar settings and confirms that each tool is switched on.

With both steps complete, Claude can access her email threads, Drive file updates, calendar events and Slack conversations, and piece together what is actually happening with the move. She can then describe the tracker she wants and where Claude should search.